**I wrote `["type"] = "object"` in my schema dictionary for Claude structured outputs in C#, and the compiler objects. What's the right way to fill it?**

The `Schema` on `JsonOutputFormat` in the Claude C# SDK is built as a `Dictionary<string, JsonElement>`, so every value has to be a `JsonElement`. Convert each one with `JsonSerializer.SerializeToElement(...)` from `System.Text.Json`. That covers the string `"object"` for `type`, an anonymous object for `properties`, a string array for `required`, and `false` for `additionalProperties`:

```csharp
Format = new JsonOutputFormat
{
    Schema = new Dictionary<string, JsonElement>
    {
        ["type"] = JsonSerializer.SerializeToElement("object"),
        ["properties"] = JsonSerializer.SerializeToElement(new
        {
            sku = new { type = "string" },
            in_stock = new { type = "boolean" },
        }),
        ["required"] = JsonSerializer.SerializeToElement(new[] { "sku", "in_stock" }),
        ["additionalProperties"] = JsonSerializer.SerializeToElement(false),
    },
},
```

This `Format` belongs inside an `OutputConfig`.